**Exit codes 0 and 2 in a `PreToolUse` command hook**

A `PreToolUse` hook of `"type": "command"` is a shell command that Claude Code runs before a tool call executes. When such a hook signals only through its exit code, exit 0 reports no decision, so another hook remains free to deny the call. Exit 2 denies the tool call: Claude Code blocks the command and shows Claude whatever the hook wrote to stderr. A logger typically ends with 0, and a guardrail ends with 2 when it finds a forbidden command:

```bash
echo "Blocked: dropping tables is not allowed" >&2
exit 2
```